An operations lead opens with "match this payment and sync to QBO", approves the summary, and is surprised to be asked again before anything reaches QuickBooks Online. This is by design in the tres-invoice-bill-matching skill in the TRES Finance plugin for Claude Code.

After the summary table, the skill has Claude ask "Apply these changes to **{orgName}**? (yes/no)" and proceed only on yes. That yes approves the match only, meaning the link between the transaction and the invoice or bill. Fiat alignment, which changes the payment's recorded value to the invoice or bill amount, needs its own explicit yes in Step 5. The sync to the ERP needs its own explicit yes at the sync prompt. The skill's reason for confirming again is that the opening request was made before the user saw the actual match details.